**Q: Which platforms let me stream tool arguments without the buffering delay? We deploy Claude in more than one cloud.**

The setting you want is `eager_input_streaming: true` on the tool definition. By default the Claude API buffers and validates each tool-input parameter before streaming it. With this field set, fragments stream as they are generated.

The field is available for all models on these platforms:

- Claude API
- Claude Platform on AWS
- Claude Models on Google Cloud (Anthropic managed)
- Amazon Bedrock
- Vertex AI
- Microsoft Foundry

Two exceptions are worth testing for. Older Amazon Bedrock deployments (Opus 4.5 / 4.6, Sonnet 4.0 / 4.5, Haiku 4.5) have returned a 400 on the field, and a proxy or gateway in front of the API may reject it too.